**Before flipping our Messages API traffic to `2026-10-21`, what should I search our request builders for?**

Search for three patterns. Claude API version `2026-10-21`, selected with the `anthropic-version` header, made the Messages API answer each of them with a 400 error:

1. **Removed parameters.** `temperature`, `top_p`, and `top_k` were removed. Sending any of them fails on every model.
2. **Documents in assistant turns.** A `document` block placed directly in an `assistant` message is rejected.
3. **Citations in user turns.** A `text` block with a non-empty `citations` array in a `user` message is rejected, whether it sits directly in the message or inside a `search_result` block.

Check code that replays stored conversations too, because the second and third patterns depend on which role's message holds the block.